A release engineer named Obi ships a mobile backend to several environments. He would like one shortcut in Claude Code where the target and the build number change each time, so he isn't maintaining a separate prompt for every combination.

Positional arguments in a slash command handle this. A slash command is a Markdown prompt file, and `$1` and `$2` in its body stand for the first and second values typed after the command name. The command-development skill from Anthropic's plugin-dev toolkit gives this example:

```markdown
---
description: Deploy to environment
argument-hint: [environment] [version]
---

Deploy to $1 environment using version $2
```

The `argument-hint` field in the frontmatter documents what the arguments are and their order: environment first, version second. The body then uses `$1` for the environment and `$2` for the version, so one file serves all of Obi's targets.